Whether a command running in the background is subject to a time cap in Claude Code depends on the kind of session, starting with version 2.1.288. In the terminal, the desktop app or VS Code, no cap exists. In a session that runs unattended, meaning `-p`, Agent SDK, CI or cloud, the command remains under the background command time limit.